A custom `ANTHROPIC_BASE_URL` or an LLM gateway changes where Claude Code's prompt cache is located. Since caching is server-side, the cache lives wherever the requests are forwarded. In this setup caching is not guaranteed: whether previously processed content gets reused at all depends on the gateway that stands between Claude Code and the model.